`response.content` is what the Python SDK continuation of a Claude API `pause_turn` response (a paused server tool loop) sends back, in the `assistant` role after the original user message. The model, `max_tokens` and `tools` are unchanged, and neither a `tool_result` nor a new user message is added.

```python
continuation = client.messages.create(
    model="claude-opus-5-6",
    max_tokens=4096,
    messages=[
        original_user_message,
        {"role": "assistant", "content": response.content},
    ],
    tools=[{"type": "web_search_20250305", "name": "web_search", "max_uses": 10}],
)
```